Leila, a student on a coding course, wrote her first Claude Code skill and then noticed that she never marked a spot in it for the text a user types after the command. She wonders whether that text is lost. According to the skills reference in the claude-code-setup plugin, it is kept. The usual way to receive input is the `$ARGUMENTS` placeholder in `SKILL.md`, which holds all arguments as a string. If the skill's content does not contain `$ARGUMENTS`, the arguments are appended to the skill in this form:

```
ARGUMENTS: <value>
```

A skill invoked as `/deploy staging` with no placeholder in its text would therefore have `ARGUMENTS: staging` appended. Leila's skill still gets the input. To control where the value appears in her instructions, she writes `$ARGUMENTS` at that position instead.